If five trial summaries of a firm's own contracts average $0.50 USD each, a set of 2,000 similar contracts projects to about $1,000 USD. The per-document amounts in such a trial come from multiplying each Claude API response's token counts by the rates of the model used. Real samples matter because summaries differ in length across documents and across runs, so a general estimate might not match the actual cost. The rates for each model are listed on the Claude API Pricing page.